TikTok Ads Optimizer - Automations.app is a plugin listed in the Claude marketplace on claude.com, where it is offered with an "Add to Claude" button. According to its listing, the plugin audits TikTok Ads campaigns, diagnoses Pixel and Events API, and plans Spark Ads and creative tests. It also reviews Smart+, budgets, targeting and catalog performance. The package includes 11 agent skills, all described as read-only, with names such as tiktok-ads-account-audit and tiktok-ads-conversion-qa.